**`AssistantMessage` and `ResultMessage` in the Python Agent SDK**

`AssistantMessage` and `ResultMessage` are the types used to filter the `query` stream of the Python Claude Agent SDK into readable output. An `AssistantMessage` has a `content` attribute to loop over: a block with `text` holds Claude's reasoning, and a block with `name` identifies the tool being called. A `ResultMessage` carries the final result in `subtype`.

```python
if isinstance(message, AssistantMessage):
    for block in message.content:
        if hasattr(block, "text"):
            print(block.text)
        elif hasattr(block, "name"):
            print(f"Tool: {block.name}")
elif isinstance(message, ResultMessage):
    print(f"Done: {message.subtype}")
```